Nonprofits that want to look for suitable funders while working inside Claude can reach a set of prospecting tools there. Those tools evaluate funder fit the way a program officer would and sift large numbers of potential matches for the few worth pursuing. They come from Kindora, a fundraising platform for nonprofits, and the piece that gives access to them within Claude is the Kindora MCP connector.